**Our compliance feed shows a vault was archived. I assume the credentials inside it stayed as they were?**

They didn't. A `platform_vault_archived` activity in `GET /v1/compliance/activities` (the Compliance API's activity list) means that a vault was archived on the Claude API platform and that the credentials stored in it were archived with it. Vaults are workspace-scoped containers for the credentials that agents use to access external tools.

The activity gives the archived vault as `vault_id`, for example "vlt_01HX...". Its optional, nullable `workspace_id` is the tagged ID of the workspace the vault belongs to, for example "wrkspc_01HX...". Permanent deletion is a separate type, `platform_vault_deleted`, in which the stored credentials were deleted along with the vault.